**Tool results count as a user message for system message placement**

A `role: "system"` message, which delivers an operator instruction partway through a Claude API conversation, belongs directly after the newest user message. A user message made up of tool results qualifies, so an instruction can be added during a tool loop. If the last entry is Claude's own turn, the application holds the instruction until another user message exists. Breaking the placement rules causes the request to be rejected with a 400 error.